Omar maintains an open-source mapping library and has already written a Claude Code slash command that saves deployment details to a file. His question is how the later commands should read that file, mark their progress and tidy up afterward.

The deployment workflow example in advanced-workflows.md, a reference in the plugin-dev plugin's command-development skill (anthropics/claude-plugins-official), shows how. Both the validation and execution commands load the shared state with a file reference, the `@` syntax:

```markdown
Reading state: @.claude/deployment-state.local.md
```

The validation command's frontmatter sets `allowed-tools: Read, Bash`, and it updates the state to 'validated'. The execution command sets `allowed-tools: Read, Bash, Write` and updates the state to 'completed'. The cleanup command has only `allowed-tools: Bash` and ends the workflow by deleting the file:

```markdown
---
description: Clean up deployment
allowed-tools: Bash
---

Removing deployment state...
rm .claude/deployment-state.local.md

Deployment workflow complete.
```